A task, as defined by the Model Context Protocol (MCP) proposal SEP-1686 (created 2025-10-20), is a durable state machine that wraps a request and carries information about that request's underlying execution state. Tasks serve two purposes for the requestor, the party that sent the request: polling for the current state, and retrieving the result later. SEP-1686 is a historical record of the experimental tasks feature in the `2025-11-25` specification, and it does not reflect subsequent protocol changes.